If each Claude API call in a conversation is writing the whole history to the prompt cache, check the top of the system prompt for a value that varies, such as the current time or a position in a queue. Size hardly matters: Anthropic saw this outcome from a 25-token status line, and the cache read survived once that line moved to the close of the newest user turn. The rule is to put nothing request-specific ahead of the stable prefix.